# Upgrade checklist: behavior changes in Claude Code 2.1.0 through 2.1.3

Use this list when moving a team from a Claude Code version older than 2.1.0. It covers changes to existing behavior, sorted by who has to respond.

**Action needed**

- [ ] *Windows administrators:* move the managed settings file, which holds administrator-deployed settings, to `C:\Program Files\ClaudeCode\managed-settings.json`. Version 2.1.2 (January 9, 2026) deprecated the earlier path, `C:\ProgramData\ClaudeCode\managed-settings.json`.
- [ ] *SDK users:* confirm that the project's zod version satisfies `^4.0.0`. A peer dependency is a package that the consuming project provides. The SDK entries in the notes for 2.1.0 (January 7, 2026) and 2.1.2 both changed the minimum zod peer dependency to that range.

**Review your assumptions**

- [ ] *Hook authors:* the tool hook execution timeout went from 60 seconds to 10 minutes in 2.1.3 (January 9, 2026). Hooks are actions triggered by session events. Revisit any workaround written to finish inside one minute.
- [ ] *Anyone who trimmed output by hand:* version 2.1.2 stopped truncating large bash command outputs and large tool outputs, and wrote them to disk. Claude could then reach the complete content through file references.

**No action needed**

- [ ] *Authors of slash commands and skills:* version 2.1.3 merged these two concepts. The aim was a simpler mental model, and behavior did not change.

After upgrading, run `claude --version` to confirm which release is installed.